Tool calls in Claude Managed Agents (beta) can pause and wait for your approval when the permission policy is `auto`. An unattended run should reply `deny`, and no client should approve all paused calls with a blanket `allow`. The policy is set in the `default_config` of the `agent_toolset_20260401` entry, whose `configs` list switches individual tools, here both web tools, off. In Python:

```python
agent = client.beta.agents.create(
    name="Coding Assistant",
    model="claude-opus-5-6",
    tools=[
        {
            "type": "agent_toolset_20260401",
            "default_config": {"enabled": True, "permission_policy": {"type": "auto"}},
            "configs": [
                {"name": "web_search", "enabled": False},
                {"name": "web_fetch", "enabled": False},
            ],
        },
    ],
)
```